Any MCP server that expects pre-issued tokens under an authorization scheme other than `Bearer` runs into a gap described in the Sentry triage quickstart's README in anthropics/claude-quickstarts. No field for an alternative scheme exists on `mcp_oauth` credentials or on `static_bearer` credentials. Both go out as the same header, `Authorization: Bearer <token>`, because that is how every MCP credential is presented by the Claude Managed Agents vault.